A person can join a trial while refusing to let their stored samples and data be used in later research, and the refusal does not affect their place in the study. To keep that choice voluntary and distinct, the request appears in its own part of the informed consent form, or on a consent form of its own. This arrangement is what Anthropic's clinical-trial-protocol skill, from the anthropics/healthcare GitHub repository, directs Claude to write into Section 10.4, "Future Use of Stored Specimens and Data."